**Can I roll the on-call Bundle out to extra Slack channels through the Claude Tag API, like any other Bundle?**

No, the on-call Bundle is an exception. The Claude Tag API returns `400` for a request to attach it and for a request to detach it.

The restriction runs the other way as well. If an on-call setup manages a Slack channel or workspace, attach and detach requests for that channel or workspace return `400`, whichever Bundle the request names. A rollout script should skip two cases, then: the on-call Bundle itself, and any channel or workspace under an on-call setup's management. The Claude Tag API is a beta feature that's open to Claude Enterprise organizations only.